Plenty of small-business owners lack a clean connector for growth data, yet they can export deals from the CRM, export the month's sales report, download an Ads Manager campaign CSV and paste in recent reviews. Those four inputs cover funnel conversion, channel and product performance, campaign return and sentiment. A missing column is to be stated openly, as in "there's no source column, so I can't break leads out by channel." Anthropic's Small Business plugin builds this into its growth-pulse skill as the uploaded-file path, ranked as a first-class mode.